A maintainer has fixed a bug in one message helper of the Anthropic SDK for Rust and asks whether the pull request is complete, or whether the same bug lives somewhere else.

The rules shared by the Claude SDKs, recorded in the CLAUDE.md of anthropics/anthropic-sdk-rust, name two places to look. Stable and beta are parallel copies, both the generated types and the hand-written helpers over them. Whoever changes one checks whether its stable or beta twin needs the same change. The ways to create a message are copies too, so behavior added to `create` usually belongs on the streaming, parsing and tool-runner entry points. Before asking for review, the maintainer opens the beta twin of the helper and then reads through the other entry points to see which of them need the fix.